A graduate student auditing a sample support system disagrees with the expected answer for the device-troubleshooting specialist. If the log fetcher returned only the error lines, she argues, the specialist would no longer read much at all. Has she got it wrong?

According to the answer key of the support-desk example in anthropics/single-agent-loop-kit, she has done well. The planted verdict for `diagnostics` is `as-tool`, calling the subagent as a tool, because it downloads a 900-line device log on every call. The key names this as the one verdict with a fair alternative: if `fetch_device_logs` returned only the ERR lines, the big read would disappear and `diagnostics` would be a `fold`. An audit that raises this as an open question has done well.

The example keeps `as-tool` so that this path is covered too.